**How much does repeating a reminder cost? Questions and answers on turn-scoped system messages in the Claude Messages API**

*My tool loop adds the same reminder 30 times. Am I billed for 30 copies?*
Not if each copy is turn-scoped, meaning a `role: "system"` message with `"clear_at": "next_user_message"` (beta, enabled by the `mid-conversation-system-clear-at-2026-08-21` header). Such a message reaches the model for one turn and then sits in the history at no token cost. With one copy appended after each round of tool results, the 30th request renders only the copy that follows the last user message.

*What happens to the other 29?*
Each was cleared when a later user message appeared. A cleared message is still an element of `messages`, but it renders nothing and uses no input tokens. It stays that way on every later request.

*Would stripping the cleared copies save anything?*
No, since they are already free, and removing them does harm. Keep each earlier copy in place and resend it verbatim.

*What harm?*
Two mechanisms depend on earlier messages staying unchanged. One is the prompt cache, which keeps matching as long as the earlier conversation is untouched. The other applies to models with preserved thinking: thinking blocks that come later in the conversation remain valid when the history before them is intact. Dropping or rewriting a cleared message on those models makes every later thinking block fail the prefix check, and the request can get a 400 error.

*Is caching automatic?*
Prompt caching is opt-in through `cache_control`. A turn-scoped message cannot carry `cache_control` on its blocks, so set the breakpoint on the last block of the user turn before it.